**Amazon Bedrock shows up two times in the availability list for Claude Haiku 5.5. Surely that's a duplicate?**

It isn't. "Amazon Bedrock" and "Amazon Bedrock (bedrock-runtime)" are listed as separate platforms for Claude Haiku 5.5, and each has its own model ID. Claude Platform on AWS is a third, distinct option beside them.

| Platform | Model ID |
| :-- | :-- |
| Amazon Bedrock | `anthropic.claude-haiku-5-5` |
| Amazon Bedrock (bedrock-runtime) | `global.anthropic.claude-haiku-5-5` |
| Claude Platform on AWS | `claude-haiku-5-5` |

Work out which of the three your application calls, then use the ID from that row. Claude Platform on AWS takes the same unprefixed ID as the Claude API.